**Q: After an out-of-memory kill, my Managed Agents client came back up and a customer got the same email twice. My `send_email` custom tool ran again. Bug?**

That's the expected behavior of Anthropic's TypeScript reference custom tool loop for Claude Managed Agents (`client.beta.sessions`). The loop rebuilds each call's state from the session's events when it restarts, and any tool that was running when the client process died is run again. So custom tools have to be safe to repeat. The fix belongs in `callTool(name, input, signal)`, the function you write to execute tools: make a second run with the same input harmless, for example by having the email tool check whether that message already went out before sending it.